**Q: Automox MCP server for Claude: which areas do the tools cover?**

The 133 tools of the official Automox MCP server are grouped into 18 domains, meaning subject areas of the Automox environment. Its Claude marketplace listing names ten of them: devices, policies, patches, groups, webhooks, worklets, vulnerability sync, audit, reports and Splashtop remote control. That enumeration ends with "and more", so these ten are a selection from the 18 and not the whole set. The server is packaged as a Claude Desktop Extension, and you reach these areas by asking Claude in natural language.